**Q: Productivity plugin, `update` skill: does the plain command read my chat and email, or is that a flag?**

That takes a flag. The `update` skill in anthropics/knowledge-work-plugins has two modes:

```bash
/productivity:update
/productivity:update --comprehensive
```

The first is the default mode. It syncs tasks from external tools, triages stale items and checks memory for gaps. The second does everything the default mode does and adds a deep scan of chat, email, calendar and docs. That scan serves two purposes: flagging todos you missed and suggesting new memories, meaning entries about people, projects or topics that the plugin hasn't recorded yet.